**Confirming which Code Artifact was deleted**

After deleting a Code Artifact through the Claude Compliance API, a client can check that the deletion was confirmed and see which Artifact it applied to. The confirmation is the fixed value `"code_artifact_deleted"`, found in the `type` field. The deleted Artifact's ID is found in `code_artifact_id`. Both come back from Delete Code Artifact (`DELETE /v1/compliance/apps/code/artifacts/{artifact_id}`), whose 200 status marks the deletion as initiated while the content is removed asynchronously.